**A teammate's config has `global.anthropic.claude-fable-5-1` and mine has `anthropic.claude-fable-5-1`. One of us made a typo, right?**

Neither string is a typo. Both are valid model IDs for Claude Fable 5.1, and each belongs to a different Amazon Bedrock platform entry:

| Platform | Model ID |
| :---- | :---- |
| Amazon Bedrock | `anthropic.claude-fable-5-1` |
| Amazon Bedrock (bedrock-runtime) | `global.anthropic.claude-fable-5-1` |

Check which of the two each of you calls and match the ID to it. Your teammate's version, which starts with `global.`, is the one for bedrock-runtime. Amazon Bedrock is also the only place where this model's ID carries a prefix. The Claude API, for comparison, uses plain `claude-fable-5-1`.